The executive update template in the stakeholder-update skill, part of Anthropic's Product Management plugin, opens with a Green, Yellow or Red status and a one-sentence TL;DR stating the most important thing to know. It continues with progress tied to goals or OKRs, risks with mitigation plans, decisions needed with options, a recommendation and a need-by date, and next milestones with dates. The skill gives two length limits: its workflow step says under 300 words, and its executive tips say under 200 words.